**Q: My clips are 44100 Hz stereo. I figure I can feed those to a Zoom Video SDK virtual mic on Windows as they are, right?**

No, they need converting first. According to the "Send Raw Audio" example in the Zoom plugin from Anthropic's knowledge-work-plugins repository, raw audio sent through a virtual microphone must be uncompressed PCM, 16-bit signed, mono (1 channel) and little-endian. The example also flags the sample rate as important: the SDK requires exactly 32000 Hz. A 44100 Hz stereo clip misses on both the rate and the channel count. The example shows this FFmpeg command for converting a WAV file to the required format:

```cmd
ffmpeg -i input.wav -f s16le -ar 32000 -ac 1 output.pcm
```

Here `-f s16le` selects 16-bit signed little-endian PCM, `-ar 32000` sets the rate and `-ac 1` makes it mono.